**Spotting the unfinished block in a stream**

Two engineers on an interactive-fiction app compare notes. The one who uses the SDK's streaming helper sees cut-off passages filed separately. The one who reads the raw events gets half a passage mixed in with finished ones, and she finds nothing in `incomplete_content`.

Both results match how Resumable Messages streams work. In this Claude Platform beta (header `resumption-2026-10-08`), a stream doesn't fill `incomplete_content`, the list that shows an unfinished block. The stream flags the block when it closes:

```sse
event: content_block_stop
data: {"type": "content_block_stop", "index": 1, "incomplete": true}
```

When `incomplete` is `true`, the client leaves that block out of `content`. The SDK's streaming helpers do the sorting by moving an incomplete block from `content` to `incomplete_content`. A hand-written parser has to read the flag and exclude the block itself.